**Mentioning an incident versus answering the question**

Several parts of a document can mention INC-2023-Q4-011, yet someone asking "What did the eng team do with INC-2023-Q4-011?" wants the software engineering section. A hybrid search over vector and BM25 indexes might put cybersecurity at the top instead. In Claude Academy's "Claude with Amazon Bedrock" course, Claude reviews the merged results and can recognize from context that the engineering material belongs ahead of passages that only name the incident. That reordering step is LLM-based re-ranking.